A filtered list of Enterprise Frontier Safeguards (EFS) Safety Cases isn't guaranteed to be complete. When a platform holds a customer's bucket, its team does the review, and it may poll for that customer alone. To confirm nothing slipped past, the team lists Safety Cases with no filter and compares `transcripts[].user_profile_id` (Java: `transcripts[].userProfileId`; PHP: `transcripts[].userProfileID`; C#, Go: `Transcripts[].UserProfileID`) with the customer's user profile ID. The filter being double-checked is the `user_profile_id` query parameter, named `userProfileId` in Java, `userProfileID` in PHP, and `UserProfileID` in C# and Go.